**Q: A friend offered me a login on a shared server I know nothing about. If I connect Claude Desktop to it over SSH and disconnect afterward, what's the worst that could happen?**

Disconnecting doesn't remove the risk, so connect Claude Desktop only to machines that you trust. An SSH session runs Claude Code on the remote machine, and someone who has taken over that machine can act as you in Claude, even after you disconnect. While you're connected, the exposure also reaches your side: that person can use some of Claude's tools on your own computer. If you can't say that you trust the shared server, don't add it as an SSH connection in Claude Desktop.